An operations lead at a logistics company keeps three separate lists: integrations her team wants for Claude, software built on Claude that she might buy, and consultants who could help with a rollout. She wonders whether there is one place to look for all of them.

The Claude Marketplace covers all three. Anthropic announced on September 23, 2026 that it was live starting that day. It brings together plugins and connectors, agents and products, and service partners.

Her integrations list matches the connectors and plugins, of which there were more than 2,000 at launch. Her purchasing list matches the agents and products, which are Claude-powered software from other companies. Her consultant list matches the service partners, which are consulting firms and system integrators from the Claude Partner Network.